Building visuals in real time, without any code, was the idea behind a preview that Anthropic had released the fall before it announced Claude's in-line charts and diagrams on March 12, 2026. That earlier preview was called Imagine with Claude. The interactive visualizations that reached Claude's chat conversations in beta are, by Anthropic's account, a version of that feature.